Optimising a portfolio by the Markowitz, Black-Litterman (BL) or risk-parity method, and calculating Sharpe, Sortino or drawdown measures, are tasks covered by one plugin in the Claude marketplace. These capabilities form part of a set of 50 functions that run on the live pyvar.com API. The plugin providing them is Pyvar Portfolio Analytics.